**Decision guide: can my deployment use on-demand compaction?**

On-demand compaction suits an application that wants to decide for itself when a Claude conversation gets summarized. One request carrying the `compaction` parameter yields a summary in place of a reply. Three questions settle whether you can use it.

**Is your model supported?** These are the supported model IDs, by family:

- Fable: `claude-fable-5-2`, `claude-fable-5-1`, `claude-fable-5`
- Mythos: `claude-mythos-5-2`, `claude-mythos-5-1`, `claude-mythos-5`, `claude-mythos-preview`
- Opus: `claude-opus-5-6`, `claude-opus-5-5`, `claude-opus-5`, `claude-opus-4-8`, `claude-opus-4-7`, `claude-opus-4-6`
- Sonnet: `claude-sonnet-5-6`, `claude-sonnet-5-5`, `claude-sonnet-5`, `claude-sonnet-4-6`
- Haiku: `claude-haiku-5-5`

The summarization call runs on the model named in the compaction request, and it also takes that request's system prompt, tools and thinking settings. Tool definitions are read during the call, but no tool is ever run.

**Is your platform covered?** The feature is offered in beta on the Claude API, Amazon Bedrock, Claude Platform on AWS, Microsoft Foundry, and Claude Models on Google Cloud in both its Anthropic managed and Google managed forms. If you use Amazon Bedrock's `bedrock-runtime`, access goes through the InvokeModel API and the beta is sent in the request body.

**Can you send the beta on follow-up calls?** The beta value is `compact-2026-09-04`. The summary request needs it, and so does every subsequent request that includes the signed `compaction` block that the summary request returned. Plan for it in the code path that handles ordinary turns as well as the one that compacts.